**OAuth 2.0 for connectors in the Connectors Directory**

OAuth 2.0 is the authentication that a connector submitted to Claude's Connectors Directory must use when its tools act on a user's account. A connector, which is an MCP server providing tools and data to Claude, can instead use no authentication when it serves public data. The chosen setup has to work for Claude's client before submission. Authors don't need Verified status or any separate approval for authentication to work.